Setting two outputs against each other in a blind A/B comparison is a task that Anthropic's skill-creator skill hands to a specialized subagent. The skill, which lives in the claude-plugins-official repository on GitHub and is used to create, edit and measure skills, stores the instructions for this task in its `agents/` directory. The file that explains the blind comparison of two outputs is `agents/comparator.md`.